**No counter needed for Claude API tool calls**

Before sending a scheduling request to `claude-opus-5-6`, a developer does not have to predict whether it will use the calendar tool once or several times. How the model divides the work determines that. Code that hardcodes a number of rounds assumes something it doesn't have to. Each response already reports whether another tool run is wanted, so the Python loop reads that signal and adapts. The field carrying it is `stop_reason`, and the value meaning "run a tool" is `"tool_use"`.

```python
while response.stop_reason == "tool_use":
    ...  # may execute once or several times
```